# Questions and answers: what a Claude Agent SDK hook can return

**What does a hook callback get, and what does it give back?**
In the Claude Agent SDK, a hook is your function that runs when an agent event occurs. Its input is the event's details. Its output is an object, and that object can let the operation proceed, block it, change its input, or add context to the conversation.

**Are hooks only for saying yes or no?**
No. Hooks can transform inputs and outputs as well, which covers cases like injecting credentials or redirecting a file path. They can also require human approval before sensitive actions, with database writes and API calls as typical cases.

**How does a `PreToolUse` hook refuse a tool call?**
`PreToolUse` is the event that fires before a tool call. To block the call, the callback returns `hookSpecificOutput` in this shape, shown for the Python SDK, where `input_data` is the callback's first argument:

```python
return {
    "hookSpecificOutput": {
        "hookEventName": input_data["hook_event_name"],
        "permissionDecision": "deny",
        "permissionDecisionReason": "Cannot modify .env files",
    }
}
```

`hookEventName` repeats the event name from the input, `"deny"` is the decision, and `permissionDecisionReason` states the grounds. The TypeScript SDK uses the same field names.

**What should the callback return when it has no objection?**
It can return an empty object: `return {}` in Python or `return {};` in TypeScript.

**Does `{}` approve the call?**
It does not. An empty object means that the hook has made no decision, and the tool call goes through normal permissions. A guard hook commonly has two exits for this reason: a deny object for the calls it wants to stop and `{}` for the rest.